A revenue operations specialist is writing an internal guide to a plugin that links Claude with the sales team's history. He has already covered the functions named for accounts and opportunities, and he needs an accurate list of everything left over.

The plugin is Backstory, and its Claude marketplace listing shows 18 tools. Eight have neither "account" nor "opportunity" in their names. Four of those are named for records:

- `fetch_records`
- `find_record_by_crm_id`
- `preview_records`
- `top_records`

The last four fit none of these groups:

- `backstory_home`
- `get_engaged_people`
- `get_scorecard`
- `situation_search`

His guide should keep `get_engaged_people` and `get_scorecard` apart from two similarly named Backstory tools, `get_opportunity_engaged_people` and `get_opportunity_scorecard`, which the listing shows as separate entries. The "crm" in `find_record_by_crm_id` stands for customer relationship management, the system whose records Backstory connects to Claude.